**Decision guide: which extension does the Slack bridge need?**

The Slack × Claude Managed Agents quickstart in anthropics/claude-quickstarts replies to Slack mentions in-thread. Its CLAUDE.md instructs Claude to offer extensions only once that base bridge works, and to ask the user which they want, if any. Six are listed: a GitHub repo mount, MCP tools, outcomes, multiagent, a memory store and custom tools. The questions below match needs to them.

**Should the agent have a repository in its session container?** Mount one by passing `resources: [{type: "github_repository", ...}]` on `sessions.create`.

**Should the agent act, and not only reply?** Choose MCP tools, such as Slack or GitHub MCP. Add `mcp_servers` and `mcp_toolset` to `agents/slack-assistant.md`, add a `vaults/<name>.yaml` file for the credential, then set `vault_ids` on the session. The `ant apply` provisioning command manages vault files from ant 1.34.

**Should work be graded against a rubric and iterated on?** Outcomes do this. Send a `user.define_outcome` event instead of `user.message`.

**Does information need to persist across sessions?** Add `memory_stores/<name>.yaml` and apply it. Then take the store's ID from `claude-lock.json`, where resource IDs are recorded, and use it with `resources: [{type: "memory_store", ...}]` on `sessions.create`.

**Must a tool execute on the host side?** Custom tools handle that through two events, `agent.custom_tool_use` and `user.custom_tool_result`.

**Is a coordinator with subagents wanted?** That is the multiagent extension, configured in `agents/slack-assistant.md`.